**Why `bypassPermissions` in a repo's Claude Code settings stopped working**

*Our repo has had `"defaultMode": "bypassPermissions"` in `.claude/settings.json` for ages and it always worked. Now Claude Code prompts me again. Is this a bug?*

It's intended. Before Claude Code v2.1.257, `bypassPermissions` was honored from any settings file. From that version on, project settings (`.claude/settings.json`) and local settings (`.claude/settings.local.json`) can't switch it on. Those two files can't switch on `auto` either.

The `permissions.defaultMode` key itself is still valid in user, project, local, and managed settings. The restriction concerns these two values only. Move the value to your user file, `~/.claude/settings.json`:

```json
{
  "permissions": {
    "defaultMode": "bypassPermissions"
  }
}
```